`ToolResultBlockParam`, `ToolUseBlock` and the `Tool*` tool definition classes are non-beta types of the Anthropic C# SDK for the Claude API. All of them belong to `Anthropic.Models.Messages`, the namespace used with `client.Messages.*`. Tool types for the beta endpoint are named `BetaTool*` and belong to `Anthropic.Models.Beta.Messages`, which is used with `client.Beta.Messages.*`. The asterisk in both patterns stands for the rest of a class name.

```csharp
using Anthropic.Models.Messages;       // Tool*, ToolUseBlock, ToolResultBlockParam
using Anthropic.Models.Beta.Messages;  // BetaTool*
```